Two platforms currently don't offer the Enterprise Frontier Safeguards (EFS) beta to a company that has a Business Associate Agreement (BAA) with Anthropic: Claude Models on Google Cloud (Google managed) and Amazon Bedrock. An existing EFS user on one of them should check with its Anthropic account team before switching on a setting that itself needs a BAA. That setting is HIPAA readiness.